**`allowedMcpServers`, `strictKnownMarketplaces` and `allowedHttpHookUrls`**

These three lists all ship empty in the Claude Code HIPAA settings example from the anthropics/claude-code GitHub repository. The organization fills them with what it has reviewed: MCP servers in `allowedMcpServers`, plugin marketplaces in `strictKnownMarketplaces`, and HTTP hook URLs in `allowedHttpHookUrls`. While empty, `allowedMcpServers` and `strictKnownMarketplaces` block everything. `allowedHttpHookUrls` is one of the lists that merge across scopes.